Planning the launch of a new site with the SearchAtlas Toolkit plugin for Claude covers three areas: the site's architecture, an SEO brief for each page with keywords, metadata, schemas and FAQs, and the tracking setup. Live data from the SearchAtlas MCP (Model Context Protocol) grounds that plan. The toolkit's command for planning a complete new-site launch is `/launch-website`.